**Q: Quick shell command to list the required callbacks in the Zoom Windows Meeting SDK headers?**

Search the headers for `= 0`, which marks a pure virtual method, meaning one that your listener class has to implement. The partner-built Zoom plugin in Anthropic's `knowledge-work-plugins` repository gives these commands in its Virtual Method Implementation Guide:

```bash
# Find all pure virtual methods (ending with = 0)
grep "= 0" SDK/x64/h/*.h

# Find methods in specific interface
grep "= 0" SDK/x64/h/auth_service_interface.h
grep "= 0" SDK/x64/h/meeting_service_interface.h
```

The first command covers every `.h` file in `SDK/x64/h`. The other two target one interface header each: `auth_service_interface.h` declares `IAuthServiceEvent`, and `meeting_service_interface.h` declares `IMeetingServiceEvent`.